A contracts lawyer is about to open a file for a returning client and would like to reuse the short name she gave last year's engagement, which has since been archived. In the `matter-workspace` skill of Anthropic's claude-for-legal corporate-legal plugin, that short name is called a slug. Slugs are lowercase with hyphens, as in the skill's own examples `acme-msa-2026`, `zenith-renewal` and `vendor-xyz-nda`. When she runs `/corporate-legal:matter-workspace new <slug>`, the skill first has Claude confirm that the slug is not already present in either `matters/<slug>/` or `matters/_archived/<slug>/`. Because the check covers the archive folder as well as active matters, last year's name counts as used, and Claude is told to ask her to pick a different slug.